**Briefing: state standards in the `k12-lesson-differentiation` skill**

**Subject.** This briefing covers how the lesson differentiation skill in anthropics/k12-teacher-skills handles a teacher's U.S. state when it resolves English Language Arts (ELA) and science standards through the Learning Commons Knowledge Graph connector.

**Obligation.** The graph calls come before drafting whenever the connector is available, and the skill treats failing to make them while connected as a critical failure. A standard code named in the teacher's lesson is noted, because resolution searches by it. In science that code is a Performance Expectation (PE) code from the Next Generation Science Standards (NGSS).

**Parameters.** Both subjects use `find_standard_statement`. ELA passes `academicSubject="English Language Arts"`, and science passes `academicSubject="Science"`. Each adds `jurisdiction="<state>"` when the state is known. For ELA, Claude extracts the verbatim standard text, its `code` and its `caseIdentifierUUID`. For science it retrieves the PE's verbatim text and `caseIdentifierUUID`.

**State-specific results.** In either subject, when a jurisdiction was passed and the graph returns a state-specific standard, Claude is to use that standard's code and text verbatim.

**Texas.** The state uses TEKS Science, so `jurisdiction="Texas"` is passed when the teacher's state is Texas.

**A consequence for lesson lookup.** Science lessons are found with `find_curriculum_lessons` and `author="OpenSciEd"`. One mode searches by the standard's `caseIdentifierUUID`. It is meant for an uploaded or fetched lesson whose position and title cannot be recovered, and it does not apply when the teacher merely named the lesson. OpenSciEd lessons align to Multi-State (NGSS) standards only, which means that a state-specific PE UUID lacking an exact crosswalk returns no results in this mode.